**Q: Does `/matter-intake` figure out whether we have a conflict of interest?**

It does not. The `/matter-intake` skill in the litigation-legal plugin of Anthropic's claude-for-legal repository states that its conflicts step is not about the skill deciding whether a conflict exists. That decision is the judgment of the user or the firm. The step has a narrower purpose: to make sure that the check happened and that the record reflects it. In practice, the skill collects details such as the status, the method, who cleared the check and which names were run, while the people responsible decide whether anything found is a conflict.